# Code review: exception handling with the Python Claude SDK

In the submitted handler, `run_stream()` is the application's own function that streams a response from the Claude API, and the other helpers are also application code.

```python
try:
    run_stream()
except anthropic.RateLimitError:
    reschedule()
except anthropic.EnforcedSpendLimitReachedError:
    pause_jobs()
except anthropic.APIError:
    log_failure()
```

**The spend-cap branch never runs.** A class also catches its subclasses, so `RateLimitError` takes `EnforcedSpendLimitReachedError` first. Each error code has a class of its own, and the narrower class belongs on top.

**A dropped stream escapes.** `APIError` covers error responses, stream error events, connection failures before a response, and client timeouts. A connection that drops or stalls mid-stream needs `httpx2.TransportError`, from `httpx2`, the SDK's HTTP library.

**A 402 billing error has no branch.** That status lacks a dedicated class. `APIStatusError` catches every error response and also an error event in a stream, so compare its `status_code`.

```python
import anthropic
import httpx2

try:
    run_stream()
except anthropic.EnforcedSpendLimitReachedError:
    pause_jobs()
except anthropic.RateLimitError:
    reschedule()
except anthropic.APIStatusError as e:
    if e.status_code == 402:
        report_billing()
    else:
        log_failure()
except anthropic.APITimeoutError:
    report_timeout()
except anthropic.APIConnectionError:
    report_network()
except httpx2.TransportError:
    report_dropped_stream()
```

`APITimeoutError` means the SDK stopped waiting. It sits above `APIConnectionError` because the latter catches every connection failure before a response arrives, client timeouts included.

Further branches can use the status classes in the `anthropic` package, whose names the TypeScript SDK shares: `BadRequestError` (400), `AuthenticationError` (401), `PermissionDeniedError` (403), `NotFoundError` (404), `ConflictError` (409), `ContentTooLargeError` (413), `UnprocessableEntityError` (422), `RateLimitError` (429), `GatewayTimeoutError` (504), and `OverloadedError` (529). Place them above `APIStatusError`. `InternalServerError` handles any 5xx, such as 500, 504, and 529.